**Our account has a growing pile of identical agents in Claude Managed Agents. The service builds one per incoming request, then opens a session. Isn't that the normal pattern?**

It isn't, and that pattern is what produces the pile. An agent in Claude Managed Agents is a persisted configuration (model, system prompt, tools), and `agents.create()` is a one-time setup step. At the top of your hot path, it accumulates orphaned agents and adds create latency to every request for nothing.

Move the call into a setup script or a guarded `if agent_id is None:` block, and persist the returned `agent_id` in a config file, environment variable or secrets manager. You can also define the agent as a version-controlled file and sync it with `ant apply`, which records the ID in `claude-lock.json`. Each request then loads the ID and calls `sessions.create()`.